# Interview question: "Your fallback credit retry failed. What happens next?"

**Prompt for the candidate.** A Python service on the Claude API retries refusals on a second model with the `fallback-credit-2026-07-01` beta. Its first retry, which continued the refused partial response and sent the credit token, did not succeed. Describe the next move.

**A strong answer starts with the purpose.** Fallback credit spares the developer from paying to cache a conversation twice: a retry bearing the refusal's token is charged at cache read prices, which are not the same across models. Failure is the uncommon path, because most retries redeem the token at once.

**It then asks which status code came back.**

- *529, redemption temporarily unavailable.* Nothing should be simplified. The token remains, and the SDK retries.
- *400.* The API rejected this retry, so a simpler one follows. The service drops the partial assistant message and resends the original messages with the same `fallback_credit_token`. The credit is still within reach at this point.

**It can write the loop.** Here `attempts` lists the (messages, token) pairs in order, and `send` calls `client.beta.messages.create`:

```python
numbered = enumerate(attempts, start=1)
for index, (retry_messages, retry_token) in numbered:
    try:
        response = send("claude-opus-4-8", retry_messages, retry_token)
        break
    except anthropic.BadRequestError:
        if index == len(attempts):
            raise
```

**Follow-up probes.** Ask why only one exception type is caught. The reason is that a 400 is the only error that justifies stepping down. Ask why counting starts at 1: `index == len(attempts)` then identifies the last attempt, whose 400 is raised to the caller while earlier ones pass quietly.

**A weak answer** discards the token after the first error. That pays the normal price too early, and it runs server tools again if the refused response used any.